An effort limit, part of model access settings for Claude Enterprise plan organizations, determines how much computation members can apply per response on a given model. Higher effort levels produce more thorough responses and also consume more usage, so the limit sets how far members can go in that trade. The levels on offer are not uniform: they differ from one model to another, and some models do not support effort level settings at all.